Users who want Claude to call an MCP server in their private network click Connect next to that server under Settings → Connectors in claude.ai, one server at a time. For a server behind MCP Tunnels (private beta), an organization admin first has to register it after the tunnel is up. A gateway route keyed `docs` on the tunnel domain `abcd1234.tunnel.anthropic.com` gives the hostname `docs.abcd1234.tunnel.anthropic.com`, and that tunnel hostname is what the admin enters under Organization Settings → Connectors → Add → Custom → Web.